Should the app ask, or wait to be told? A developer on a veterinary-clinic scheduling platform faced that choice when tracking which clinic groups Anthropic had approved for the safeguards program that the platform offers.

For Enterprise Frontier Safeguards (EFS), Claude Platform supplies both, and they do different jobs. The `programs.efs` field on the customer's user profile holds the actual status, `pending`, `active`, or `rejected`, and comes back from this request:

```
GET /v1/user_profiles/{id}
```

The `user_profile.program_status_updated` webhook event is the prompt to look. It says only that a customer's EFS status might have changed, and it contains no status. The scheduling platform therefore subscribes an endpoint to the event, retrieves the profile named in each one, and displays what `programs.efs` says. It also keeps a scheduled check, because some changes, such as a profile's deletion, send no event.